Sofia juggles several branches in side-by-side checkouts and works with GitLab from the command line. On her Mac, some commands began failing as read-only when Claude Code ran them.

Claude Code 2.1.323 tightened the sandbox, the restricted environment for shell commands. On macOS and Linux, these worktree commands now fail read-only:

```
git worktree add
git worktree move
git worktree remove
```

Commits fail the same way in any worktree the session wasn't started in or given, even when that worktree is inside the project.

The release also affects the GitLab CLI. Inside the Bash sandbox, `glab config set` without `--global` or `--host` fails read-only, and so does `glab config edit --local`. The changelog says to run those `glab` commands outside the sandbox, which Sofia does.